**Q: Which exact `anthropic` version should I target for a 0.x to 1.x Python upgrade, and how can I tell what's been released?**

Aim for the newest published 1.x, and confirm it exists before writing any pin. Either command gives you the answer:

```bash
pip index versions anthropic
```

```bash
curl -s https://pypi.org/pypi/anthropic/json
```

With the `curl` version, read the keys under `releases` in the JSON. Pick the highest 1.x from the list and leave 2.x aside, because it sends a different API version and has its own migration. Should the list contain no 1.x release at all, stop there, since a requirement for it could not be installed.